A former physiotherapist, Grace, built a home-exercise app that has stalled through three iteration cycles. She has given Claude her retention data, user feedback and original problem hypothesis, and now wonders what to ask.

Anthropic's "The Founder's Playbook: Building an AI-Native Startup" supplies three questions for this diagnostic in its MVP stage chapter, where PMF stands for product-market fit:

1. "Is there a segment in this data responding differently than the rest?"
2. "Is the gap between designed value and experienced value a positioning problem or a product problem?"
3. "What would have to be true for the current product to find genuine PMF, and is that scenario realistic given what you're seeing?"

The guide notes that the right audience is often already in the data, just underweighted. It adds that adjusting onboarding, messaging, or core feature emphasis can potentially fix weak resonance without changing what was built.